**My PreModelSwitch hook returns "ask", and I assumed users would get a confirmation everywhere. Changing the model in `/config` just gets refused, though. Bug?**

That is the intended behavior in Claude Code. The confirmation prompt for `permissionDecision: "ask"` can appear in one place only: the `/model` command in an interactive session. Every other surface handles `"ask"` as a refusal, and that includes `/config`, non-interactive mode started with the `-p` flag, and `set_model` requests from an Agent SDK host or Remote Control.

When your hook runs in automation or behind an SDK app, expect `"ask"` to stop the switch outright, and return `"allow"` for the switches that should go through there. The PreModelSwitch event itself requires Claude Code v2.1.251 or later.